**No Connect on the page while Claude Code is waiting**

Pressing Enter in the terminal is the move when claude.ai offers no Connect and Claude Code is still waiting: it checks whether the MCP server works with no sign-in. The situation arises when a connector at that address is already on your account and only the connection is unfinished. Ordinarily you complete it by signing in on the opened page or by connecting at claude.ai/customize/connectors. This is the "Finish connecting" case of `claude mcp add --web` on Pro, Max, or Ultra (v2.1.330+), not the Team or Enterprise flow.